**Q: My coordinator agent references a skill as `latest`, and its subagents pin the newest version number. Those are the same thing, so self-hosted Claude Managed Agents 0.20.0 should accept it, right?**

No. In self-hosted Claude Managed Agents releases after 0.17.0, what matters is how the version is written. When a coordinator and its subagents express the version of one skill in different ways, sessions fail to start. `latest` counts as different from the newest number, even if you expect both to name the same version.

Choose a single value for that skill's version and write it identically in the coordinator and in each subagent. After updating the subagents, point the coordinator to the updated ones.